# How to set up a self-serve data channel with Claude Tag

At a fast-growing startup, every function wants numbers, and the data team has to decide whose request comes first. Anthropic's "The Claude Tag guide for startups" (November 13, 2026, by Michael Segner and Jacqueline Wibowo) addresses this with Claude Tag, which a team uses by tagging @Claude in a Slack channel and adding connectors. Once Claude Tag is connected to the company's data, anyone can ask in plain English without waiting in the data team's queue. The steps below follow the guide's example setup.

1. **Pick channels.** The examples are #data-requests, #ask-revops and #metric-definitions.
2. **Add connectors.** The guide lists dbt, GitHub, Metabase, BigQuery, Snowflake, Databricks and Notion.
3. **Plan threads and routines.** Keep one question per thread. The other suggestions are a weekly pre-standup readout, launch and experiment readouts, pipeline failure triage and new question triage.
4. **Post the starter instruction**, replacing the bracketed placeholder with the repo that holds the team's definitions.

```text
@Claude remember for this channel: answer from our governed models and the definitions in [data skills repo]. If the data isn’t covered there, say it’s unvalidated instead of guessing. Lead with the answer, then give the number, what’s driving it, and any caveat. Check recent incidents, releases, and Slack discussions before explaining a change. If a metric’s definition is unclear, ask which one we mean. For anything important, share your plan or SQL before you run it. Separate what you verified from what you assumed, and list any open data quality warnings at the end of your answer. If someone finds a mistake, draft a fix for a data team member to review. If a question comes up twice, suggest scheduling it.
```

The instruction keeps people involved at specific points. The team sees the plan or SQL before an important query runs, unclear metrics go back to the asker as a question, and a data team member reviews any fix that Claude drafts.